**Block nonessential telemetry and the Claude Code sign-in**

**Block nonessential telemetry** is an Enterprise Admin Console setting that doesn't cover the sign-in from Claude Code in the terminal. Even with the setting on, the sign-in to the organization sends some usage metrics to `api.anthropic.com` and to Datadog at `http-intake.logs.us5.datadoghq.com`. The cause is timing: Claude Code downloads the setting after the sign-in.